**Choosing a Bedrock API for an invoice reader**

*Short and practical:* Building a tool where Claude reads PDF invoices on Amazon Bedrock. Which API handles PDFs, InvokeModel or Converse?

**Answer:** Either one. On the `bedrock-runtime` endpoint, PDF support for Claude is available through the Converse API and through the InvokeModel API, so PDF input doesn't settle the decision.

Let your other requirements decide. Several Claude features on `bedrock-runtime` go through InvokeModel, including mid-conversation system messages on select models and compaction on demand, which is in beta on supported models. Whichever API you choose, Bedrock's 20 MB request payload limit applies, and large documents might reach it before the token limit.